**Q: If I want one of Anthropic's financial services agents in Claude Cowork and also as a Managed Agent, am I looking at two separate codebases?**

No, it's one source. The GitHub repository anthropics/financial-services holds both Claude Cowork plugins and Claude Managed Agent templates for financial services, and every named agent in it, such as Pitch Agent, Market Researcher or GL Reconciler, ships two ways. You can install it as a Cowork plugin, or deploy it as a Managed Agent template through the Claude Managed Agents API. The repository's README puts it as "Same system prompt, same skills — you choose where it runs." The two forms are wrappers around the same agent definition.